**My understanding is that Claude Code in the terminal has its own allowance, separate from my Claude chats. So usage credits only cover the chat app, right?**

That's mistaken on both counts. On a paid Claude plan (Pro, Max or Ultra), your Claude conversations and your Claude Code terminal usage are added together, and the combined total counts toward your limits. Usage credits, the pay-as-you-go option that lets you continue at standard API rates after an included limit is used up, apply to both interfaces as well. A long coding session in the terminal therefore draws on the same limits as your chats, and with credits enabled either one can continue on credits.